# Two certificate questions for each new tunnel route

Adding a server to a Claude Enterprise MCP tunnel raises two separate TLS questions. One concerns the certificate that the tunnel's proxy holds. The other concerns the certificate authorities (CAs) that the proxy trusts when a route, the mapping from a name to an internal URL, uses `https://`.

## Does the proxy's server certificate cover the new hostname?

A new route produces a new hostname. If the proxy uses a wildcard certificate, which is what the setup component supplies, nothing changes. With a non-wildcard certificate, renew it and make sure the replacement also covers that hostname.

## Does the proxy trust the internal server's CA?

This question arises for `https://` internal URLs, and the answer depends on where the CA comes from.

| CA behind the internal server | Proxy setting |
| --- | --- |
| Public, or added by you to the proxy's image | `upstream.tls.include_system_cas` set to `true` |
| Any other private CA | `upstream.tls.ca_file` set to a bundle mounted in the proxy's container |

When a bundle exists, add the new CA alongside the ones it contains. All routes run on the same proxy settings, so removing a CA would take it away from the servers that rely on it.

## Writing the setting

Each dot marks one level of nesting, and an `upstream` key that is already present gets extended. On Docker Compose, both the route and the proxy setting go in `config/mcp-proxy.yaml`:

```yaml
routes:
  status: https://status-mcp.example.com:443
upstream:
  tls:
    include_system_cas: true
```

Compose needs the route's name in a second file as well, `config/tunnel-client.yaml`:

```yaml
servers:
  - name: status
```